Adding an allow rule for traffic that a Claude Tag Bundle credential already matches is something to avoid. In most cases Agent Proxy still applies the credential after the allow entry lets the request through, including a credential from a wider level of the precedence order. Some channels behave differently and can send the request with no credential. Among them are channels barred from workspace-level and wider credentials, a restriction named channel-only access. Allow entries are Bundle domain entries, which Claude Enterprise organizations alone can manage through the beta Claude Tag API.